`subbly` is the component of the Subbly Ecommerce Toolkit plugin that serves as the entry point. Its description opens with "Start here for any Subbly task." It goes on to say that the component should be used when the user mentions Subbly, or their Subbly store or shop. The plugin is listed in the Claude marketplace and connects an AI assistant to Subbly, the ecommerce platform.